**Claude Console new navigation: renamed and merged pages**

The Claude Console's new navigation did more than rearrange the sidebar into sections such as Messages and Agents. It also changed some of the pages themselves. Anthropic's changelog puts it this way: "A few pages are renamed or merged." The change affects a few Console pages, not the whole set.